The lead developer of a knitting-pattern converter has the right permissions on her Google Cloud project, yet Google stops her on the way to the web console for her team's Claude account. She assumes the console is part of Google Cloud and keeps rechecking the project.

Her team uses Claude Models on Google Cloud (Anthropic managed), the Claude API run by Anthropic and reached through a Google Cloud project. Google treats its Claude Console as a third-party app, so a second gate exists besides the `roles/claude.admin` role: the app access settings of her Google Workspace or Cloud Identity administrator. A person whom Google blocks can't use the Claude Console until that administrator allows the app. She should ask an administrator with the **Service Settings** privilege to allow it in the Google Admin console, starting from **Security > Access and data control > API controls**.